**I was told an eval runner has to generate diffs and change notes as well as scores. That seems like a lot for one script. Is it true for `/claude-api build-eval`?**

It isn't. The runner, the script that sends each input through your Claude app and grades the output, owes the report builder two things per variant. One is `results.jsonl`, with scores, perf and tags for each case. The other is `traces/<id>_rep<k>.json`, with each case's transcript. Attempts that fail before producing a scorable output are logged separately in an `errors.jsonl` sidecar.

When you only have a `baseline` variant, results and traces complete the job. Change notes (`change.md`), diffs (`change.patch`) and before/after snapshots belong to non-baseline variants, and they begin to matter once a `v1/` directory exists.